**Q: For a Claude Managed Agents agent, I assumed web access is all or nothing: enable `web_fetch` or don't. Can I block just a few sites?**

Yes, as of August 19, 2026. That update let you restrict the sites reachable by an agent's `web_search` and `web_fetch` tools. The settings live on each tool's entry in the `configs` array of `agent_toolset_20260401`. Set `blocked_domains` to exclude particular sites, which is your case, or `allowed_domains` to name the sites the tool may reach.

Each tool gained one extra field as well. The `web_fetch` entry accepted `max_content_tokens`, and the `web_search` entry accepted `user_location`. Since the domain settings are placed per entry, put them on each tool you want restricted.